**Q: `external_id` and `trust_grants` are missing from beta user profiles. Replacements?**

Version 2.17.0 of Anthropic's `ant` CLI (2026-12-07) removed three fields from the beta user profiles resource, and each one has a replacement:

| Removed | Use instead |
|---|---|
| `trust_grants` (and its type) | `programs` |
| `external_id` | `external_user_details.reference_id` |
| `external_user_onboarded_at` | `external_user_details.onboarded_at` |

Two of the replacements are nested under `external_user_details`, so code that read `external_id` or `external_user_onboarded_at` needs a new path as well as a new name. The removals were part of the release that gave the beta resource the same fields as the generally available resource, plus `policy_attestations`.